**Additive connector permissions across custom roles (Claude Enterprise)**

Connector permissions on Claude Enterprise plans are additive across custom roles, just as capabilities are. Custom roles are assigned to groups, so a member whose role is "Custom" can pick up several of them through group membership. For each tool on a connector, the most permissive grant among those roles is the one that counts. The organization-wide tool policy still caps the combined result afterward.